The `system()`, `thinking()` and `output_config()` methods on the `MessageCreateParams` builder set a system prompt, adaptive thinking and effort in the Anthropic Rust SDK (beta). Adaptive thinking is passed as `ThinkingConfigAdaptive::new()`. Effort is nested inside an `OutputConfig`, using a value such as `EffortLevel::High`.

```rust
let question = MessageParam::user("Hello, Claude");
let params = MessageCreateParams::builder()
    .model(Model::ClaudeOpus5_6)
    .max_tokens(1024)
    .messages([question])
    .system("Be brief.")
    .thinking(ThinkingConfigAdaptive::new())
    .output_config(OutputConfig::new().effort(EffortLevel::High))
    .build();
```